**Just installed a plugin in the Claude Code VS Code extension and a form popped up, but it only asked for two settings. Where do I change the rest?**

That form is deliberately short. After you install a plugin from the plugins dialog, which you open by typing `/plugins` in the prompt box, the extension asks only for configuration options that are required, not yet set, and lacking a default. To set or change any option, including ones the form skipped, find the plugin's row and click the **Configure options** gear icon. Some rows show a **More actions** button (three dots) instead of the gear. In that case, open its menu and select **Configure options**.